Checking whether an injected operator instruction sits in a legal spot of a Claude API conversation takes two looks. Look backward first: something must come before it, and that item must be a user message or an `assistant` message whose ending is server-tool use. Then look forward: the next item must be an `assistant` turn, or there must be no next item. So user, system, assistant passes, and user, system at the end passes, while system first or system followed by user fails. These are the placement rules for a mid-conversation system message (`role: "system"` in `messages`), which only some models support.